# Decision Guide: Skills, Subagents, an MCP Server, or an Eval?

Four techniques taught in Claude Academy's "Build with Claude" collection solve four different problems. The way to choose among them is to name the problem first.

| The need | The technique |
|---|---|
| Claude Code should follow something you wrote when a relevant task comes up | Write a skill |
| A task is big and can be divided | Split it across subagents that work in parallel |
| Claude has to reach an outside service | Build your own MCP server |
| You need to test prompts or pick a model | Run a small eval on your own data |

**Choose a skill** when the question is what Claude Code should follow for a certain kind of task. You write the skill yourself, and Claude Code follows it when a task calls for it.

**Choose subagents** when size is the difficulty. A subagent is an agent that takes on part of a larger job. A big task can be split among several of them, and they work in parallel rather than one after another.

**Choose an MCP server** when the missing piece is a connection. MCP is an open standard, and a developer who builds their own MCP server can use it to connect Claude to outside services.

**Choose an eval** when the open question is which prompt or which model to use. An eval, short for evaluation, is a test. A small one that runs on your own data serves both purposes: it tests your prompts, and it helps you choose a model.